Accustomed to payment APIs, a developer at a translation agency attaches a unique token to each write so that retries can't double up. He wants the same protection for the call that creates a Claude Tag Bundle, the resource that holds instructions, credentials and domain entries for Claude in Slack.

The Claude Tag API, a beta for Claude Enterprise organizations, offers no such token: no endpoint takes an `Idempotency-Key`. Sending the create-Bundle request twice produces two Bundles. Cleanup is manual too, since deleting a Bundle is a task that stays in claude.ai.

When the create request times out or returns a `5xx` error, his code should not resend it at once. It waits briefly, lists the organization's Bundles, and resends only if the intended Bundle is missing. Creating a Bundle is the only change that needs this check, because every other change is safe to repeat.